A financial advisor who runs a small practice uses Claude and wonders whether there is a ready-made way to let it look across her client conversations. She doesn't want to build anything herself, so she browses the Claude marketplace for something suited to advisory work.

The listing that matches is Zocks, found at claude.com/marketplace/plugins/zocks. Its tagline reads "Analyze client conversations, patterns, and insights." The page describes Zocks as a link between Claude and the client data that financial advisors rely on, and it names the tools that Zocks provides. To set it up, she uses the "Add to Claude" link on that listing, which opens in a new tab.